At an online furniture shop, the refunds agent's instructions say never to refund more than a set amount. The operations lead wants to know where that sentence should live once the refunds agent stops being a separate agent.

Anthropic's single-agent-loop-kit has a direct answer. Its audit step, Step 0, says that prompt rules that are really hard limits belong in a tool, because a tool is where they can be enforced.

During the audit Claude reads each agent's prompt and picks out rules of this kind. It does not move them yet, since the audit changes no code. It writes them in the "Prompt notes" section of `single-loop/PLAN.md`, so they are on record for the fold step, when the subagent becomes a skill, tools, or both, in the main agent. The shop's refund cap would be listed there as a rule that belongs in a tool.